**Checking a Claude Tag channel from the command line**

Looking up one Claude Tag Slack channel from a terminal takes a channel identifier (an `slch_` string, here in `$ID`), an API key sent as a Bearer token, and a single curl command that also carries the version and beta headers:

```bash
curl https://api.anthropic.com/v1/organizations/claude_tag/slack_channels/$ID \
    -H 'anthropic-version: 2026-10-21' \
    -H 'anthropic-beta: experimental-claude-tag-2026-10-21' \
    -H "Authorization: Bearer $ANTHROPIC_API_KEY"
```

The command sends a GET to the Claude API's beta endpoint named Get Slack Channel.